**Finding the execution logs of the Claude Code base action**

Execution logs from a Claude Code run started by the base action in anthropics/claude-code-action come out in a JSON streaming output format. Anyone who needs to inspect those logs in a GitHub workflow should look in the `/tmp` directory, where the action outputs them as JSON to this path:

```
/tmp/claude-execution-output.json
```